**One tool call from Claude succeeded after I started the second Compose project. That proves my MCP tunnel edit is fine, right?**

Not by itself. In a no-gap Docker Compose change to a Claude Enterprise MCP tunnel, either project can take a call once the new tunnel client connects, so the first project may have handled yours. The evidence is in the new project's proxy log, where `NEW` holds that project's name:

```bash
docker compose -p "${NEW:?}" logs mcp-proxy
```

Repeat tool calls from Claude until this log shows `request completed` with status `200` or `202`. Move on to stopping the first project only if no call fails. After a failure, remove the new project with `docker compose -p "${NEW:?}" down` before retrying, and undo or correct the edit immediately.